**Fable, Mythos, Opus and Sonnet versions with between-call reasoning in thinking blocks**

On the Claude models below, reasoning that occurs between tool calls always appears in thinking blocks of the Claude API response.

| Family | Versions |
| --- | --- |
| Claude Fable | 5.2, 5.1, 5 |
| Claude Mythos | 5.2, 5.1, 5, Mythos Preview |
| Claude Opus | 5.6, 5.5, 5, 4.8, 4.7 |
| Claude Sonnet | 5.6, 5.5 |

The guarantee concerns where the reasoning goes. A request that only processes tool results can still skip thinking.